Fourteen days passed between the first launch of million-token context and its arrival on a third platform. The Claude API and Amazon Bedrock were the first two, receiving beta support for the 1M token context window in Claude Sonnet 4 on August 12, 2025. Anthropic then announced on August 26, 2025 that the window was available on that third platform, Vertex AI.